Before settling which parameters of a project to fix, a researcher following Anthropic's Bio-Research plugin is directed to the literature with three things to find out. The first is the way successful projects dealt with their parameters, the second is which parameter choices produced breakthroughs, and the third is which over-constraints led projects to fail. In the Meta-Framework of the scientific-problem-selection skill, this search sits inside Skill 4, Parameter Strategy, and is named Literature Integration Point 4.